**Q: I assumed an MCP App in Claude is stuck with the connector's icon. Is there a way to show my own, and where would it appear?**

You can declare your own. Claude can display that icon for your MCP App (an interactive interface in the conversation) instead of the connector's icon or your listing's logo. It can show up in these places:

* The title bar, both in the side panel and in full screen
* The view's tab, where the panel presents views as tabs
* The app's tile on the **Artifacts** page, if the app has an entry point

Don't count on every user seeing it, though. Declared icons aren't available in all organizations or in all conversations.